A technical writer keeps her team's Claude Plugin in nested folders and needs that structure preserved when she uploads an update. She is unsure how a flat form upload can express a folder path.

Create Plugin Version in the Claude Plugins API (`POST /v1/organizations/plugins/{plugin_id}/versions`, for Claude Enterprise organizations only) offers two ways. The first is one `files[]` part per file, where the part's filename is the file's path within the Plugin. With cURL, a local `SKILL.md` is placed at its path like this:

```bash
-F 'files[]=@SKILL.md;filename=skills/review-pr/SKILL.md'
```

The second is a single `.zip` or `.plugin` archive holding all the files, sent as one part:

```bash
-F 'files[]=@plugin.zip'
```

With many files, the archive spares her a long list of parts. Either way, the upload must include the manifest, `.claude-plugin/plugin.json`.